**`mcpWriteToolsAlwaysAllowEnabled` in local Code sessions**

`mcpWriteToolsAlwaysAllowEnabled` is a Claude Desktop on 3P configuration key related to the **Always allow** choice for MCP tools. Its reach in local Code sessions, the Claude Code sessions that run on the user's own device, is narrow: it doesn't apply to most tools there. Starting with Claude Desktop 20.12914.0, the key does apply in those sessions to the write tools of the built-in Microsoft 365 connector.